**Troubleshooting Financial Analysis in Claude**

**Data from Daloopa or S&P Global is not available to you.**
Financial workflows in Claude assume that the necessary data integrations are already enabled, so check that first. Then check access on the provider's side. Daloopa supplies SEC filings and fundamentals, S&P Global supplies comprehensive market data, and using either provider's data may require a separate subscription or API key from that provider.

**The analysis has no connection to your earlier work or house style.**
Set up the workspace before retrieving anything. Create a project for the analysis and upload reference documents, such as previous analyses or style guides. The project maintains context and organization across the workflow.

**You have the company's numbers but nothing to compare them with.**
Add a retrieval through the S&P Global integration. Ask Claude to identify the company's main competitors from SEC filings and to retrieve their revenue growth and operating margins. In the same prompt, request the company's key business relationships, including major customers and strategic partners.

**You found a trend but cannot tell whether it is unique to the company.**
Treat the first analysis as a starting point and request follow-up based on what it showed. When a segment's growth is accelerating, ask Claude whether competitors are experiencing similar trends. When margins are expanding, ask for a comparison with peer margins, which indicates whether the improvement is company-specific or industry-wide.